Claude Platform on AWS offers self-hosted Claude Managed Agents worker operations in beta, as do the Claude API and Claude Models on Google Cloud (Anthropic managed). The Google Cloud option differs in one respect: you write the worker yourself, and it calls the Environments Work endpoints. Authentication also changes on a cloud platform, where other credentials take the place of the organization API key and the environment key.